The Zoom Plugin's SCIM2 reference, `scim2.md` in Anthropic's knowledge-work-plugins repository, includes a caution about scopes, the named permissions that a Zoom API operation requires. It notes that scope names are defined per operation and frequently use granular names. Its instruction is to check the Zoom API Hub page for the specific operation and find the exact scopes there before implementation.